Each charity on a Ruby fundraising platform defines its own sign-up fields, so the data shape is only known while the app runs. The developer has been pasting field lists into the prompt and asking Claude for JSON.

Structured outputs on the Claude API fit better: the response follows a JSON schema sent with the request, and a schema built at runtime can be sent as plain JSON. The Claude Ruby SDK accepts it as an ordinary hash under `output_config`, then `format`, in `client.messages.create`:

```ruby
response = client.messages.create(
  model: Anthropic::Model::CLAUDE_OPUS_5_6,
  max_tokens: 1024,
  messages: [{ role: "user", content: signup_text }],
  output_config: {
    format: {
      type: "json_schema",
      schema: {
        type: "object",
        properties: { name: { type: "string" } },
        required: ["name"],
        additionalProperties: false
      }
    }
  }
)
```

The code that generates these hashes should put `additionalProperties: false` on every object and leave out unsupported schema features, which cause a 400 error.